**Seeing where a Managed Agents session runs when issuing a token**

An authorization server can narrow MCP access to agents whose sessions run in a particular workspace. The ID it needs, such as `wrkspc_01JwQvzr7rXLA5AGx3HKfFUJ`, comes from Anthropic in the `workspace` claim of the workload authorization grant, the signed JWT presented for a Claude Managed Agents agent. The same JWT carries the string `managed_agents`, which Anthropic places in the `platform` claim. Workload authorization grants are a beta, offered on request.